Each entry in the `content` array of a `search_result` block, the Claude API block for citable developer content, must be a text block. That means `type` set to `"text"` and `text` set to a non-empty string. Search results hold text only, so images and other media are not supported in the array. A valid array looks like this:

```json
"content": [
  {"type": "text", "text": "Water the seedlings every morning."},
  {"type": "text", "text": "Move them outdoors after six weeks."}
]
```